**Q: While designing a worker around Claude's batch API, I assumed the submit call would hold the connection and hand back all the answers. How do the results really reach me?**

You get them by polling. With Claude's batch API, your code submits the batch and then checks back for the results, so the worker needs a step that submits and a step that polls.

The batch endpoints, the request format and the polling procedure are documented on the Batch Processing page at `https://platform.claude.com/docs/en/build-with-claude/batch-processing.md`. Read the request format there before you write the submit step, and build the polling step from the endpoints that the page describes.